`terraform apply` failing in a GitHub Actions workflow that uses Workload Identity Federation can come down to token reuse. Planning opens one connection to the Claude API and applying opens another, yet under the default behavior a GitHub Actions identity token works only once. Something must carry an access token over to the apply step. The federation environment variables don't solve this. Configure the Anthropic Terraform provider with a federation profile instead, because a profile saves the access token.